`anthropic-workspace-id header must be a valid workspace ID.` is the message that the Claude API returns when the `anthropic-workspace-id` header is present but its value isn't a valid workspace ID. It comes with HTTP status 400 and the error type `invalid_request_error`. Workspace IDs look like `wrkspc_01AbCdEfGhJkLmNpQrStUvWx` and appear in the **ID** column of the Claude Console's Workspaces page.